After clicking "Accept" to approve the managed Claude app for her bank's Microsoft tenant, Ingrid saw only an empty browser window. She can't tell whether the approval went through, and branch staff are waiting to log in on their iPads.

For Claude for Intune, the managed version of Claude for iOS for Enterprise plan organizations, this approval is admin consent, which every organization needs before employees can sign in. A blank page after accepting is expected, and the result can be checked directly:

1. In the Microsoft Entra admin center, go to Enterprise applications.
2. Open "Claude for Intune (Public)".
3. Select Permissions.
4. Look at the "Admin consent" tab for "Microsoft Mobile Application Management".

If that entry is listed, the consent worked. If it is missing, Ingrid selects "Grant admin consent" on the same page.